**I assumed Claude Cowork can't write up a decision from a thread unless the chat or email tool is connected. We can't add a connector for ours, so are we stuck?**

No, a connector (a direct link between Claude and one of your tools) isn't required. When connecting isn't an option, export the email chain or paste the thread into a file and drop it into your working folder, the `Decisions/` folder you gave Claude access to in the Claude desktop app. A text export like `pricing-thread-export.txt` works, and so does a PDF like `vendor-email-chain.pdf`. Claude Cowork uses those files as the material for the entry and adds the result to your running decision log.